**A teammate's upgrade script for self-hosted Claude Managed Agents on Docker Compose begins by clearing three `ANTHROPIC_` variables. Can I drop that line as clutter?**

Keep it. Compose passes the values of `ANTHROPIC_BASE_URL`, `ANTHROPIC_API_KEY`, and `ANTHROPIC_AUTH_TOKEN` from your terminal to the server, and the server uses them for model calls. A base URL or key that you exported for some other purpose would end up in use there. The line should read:

```bash
unset ANTHROPIC_BASE_URL ANTHROPIC_API_KEY ANTHROPIC_AUTH_TOKEN
```

It belongs in the terminal where you run Compose commands. Use a second terminal, pointed to your server, for checks such as `ant beta:sessions list --status running`.